# Choosing Among Zoom's Account, User and Device Authorization

The zoom-oauth skill of the partner-built Zoom plugin (anthropics/knowledge-work-plugins) ties each Zoom OAuth flow to a situation. The questions below cover three of its flows.

**Is the app backend automation with no user interaction?** Choose Account Authorization, also called Server-to-Server OAuth. The grant type is `account_credentials`:

```bash
POST https://zoom.us/oauth/token?grant_type=account_credentials&account_id={ACCOUNT_ID}

Headers:
Authorization: Basic {Base64(ClientID:ClientSecret)}
```

With this choice there is no refresh token to store. The response holds only `access_token`, `token_type` (bearer), `expires_in` (3600), `scope` and `api_url` (`https://api.zoom.us`). The token expires after 1 hour, and the backend then requests another.

**Does the app act on behalf of users, on a device with a browser?** Choose User Authorization, the authorization code flow. It opens with a redirect:

```
https://zoom.us/oauth/authorize?response_type=code&client_id={CLIENT_ID}&redirect_uri={REDIRECT_URI}
```

The user signs in and grants permission, after which Zoom sends the user back to `redirect_uri` with the authorization code in a `code` query parameter.

**Who must approve, and how far should access reach?** The skill separates two app types. A user-level app can be authorized by any individual user and reaches only that user. An account-level app gets account-wide access through admin scopes, and only a user with admin permissions can authorize it.

**Does the device lack a browser?** Choose Device Authorization (Device Flow). Meeting SDK apps are the skill's example. This flow has a prerequisite: "Use App on Device" must be enabled, and the setting is found at Features > Embed > Enable Meeting SDK.